**Q: What's the procedure for an Anthropic staff member who wants to add an entry to claude-code-playground?**

There are four steps, and they take place in the private source repository behind anthropics/claude-code-playground. First, the staff member copies `_template/README.md` into a new folder under the right directory, using the directory map in the root README to choose it. Second, they work through every item in `_template/PREFLIGHT.md`, stopping to ask if any item is not a clear yes. Third, they run the private repository's pre-flight scan locally. Fourth, they open a pull request using the pull request template. Only Anthropic staff add new entries, so this procedure is not a route for outside contributors.